Skipped tests were once counted as covering a business rule by the proof step of the code-modernization plugin for Claude Code. The run that exposed this now has five of its six critical rules flagged as named only by tests that did not run. In that same run, 6 of 24 new comparisons with the old application differed and the independent check returned NOT PROVEN, although two architecture blockers (cart updates lost under parallel requests, and an order confirmation unsafe to replay) had been designed out. It was the trial rebuilding JPetStore, a Java and JSP application, as a REST API.